Adding a space between "distri" and "butes" breaks a word in two, while leaving one out between "as" and "a" runs two words together. An app faces this choice after a streamed Claude Messages API reply is interrupted and then resumed with a new request. If the stream broke between words, a space belongs at the seam; if it broke within a word, none does. The position of the interruption thus decides how to join the saved text and the resumed text.